**On 0.17.0: can I skip the "From 0.18.0" changes?**

*Question:* We never installed 0.18.0 of self-hosted Claude Managed Agents, so I assume its list doesn't apply. I was planning to just follow the changelog's upgrade steps.

*Answer:* Both assumptions need correcting. The "From" lists in Anthropic's upgrade guide hold the changes to make when leaving a release, and you apply the one for your installed release plus those for every later release. Start with the first list and stop after yours, so "From 0.18.0" is included. As for `CHANGELOG.md` in the new archive, read the entry for each release after 0.17.0 to catch less common changes and security fixes that call for replacing keys. Use the upgrade guide's procedure in place of the changelog's.